`dotnet new console -n ClaudeQuickstart` creates the console project that the Claude API C# quickstart builds on. After the Anthropic C# SDK is added with `dotnet add package Anthropic`, the contents of `Program.cs` are replaced. The new code opens with two directives:

```csharp
using Anthropic;
using Anthropic.Models.Messages;
```

It then sends a request to Claude, loops over the content blocks of the reply, and writes each text block to the console with `Console.WriteLine(textBlock.Text)`.